**`mcp-publisher login dns google-kms`**

`mcp-publisher login dns google-kms` logs in to the official Model Context Protocol (MCP) Registry, currently in preview, using DNS authentication with a Google KMS key. An initial login attempt shows the public key as an "Expected proof record":

```bash
mcp-publisher login dns google-kms --domain="${MY_DOMAIN}" --resource="projects/${MY_PROJECT}/locations/global/keyRings/${MY_KEYRING}/cryptoKeys/${MY_KEY_NAME}/cryptoKeyVersions/1"
```

That output is the `v=MCPv1; k=ed25519` TXT record to copy and place on the domain apex.